`PrerecordedOptions` is the Deepgram Python SDK class that carries the transcription settings in the Claude Cookbook's Deepgram notebook (published April 10, 2024). The notebook sets `model="nova-2"`, a Deepgram model, and `smart_format=True`. It then passes the options, along with `payload` (the dictionary holding the audio bytes), to `transcribe_file` on the `deepgram` client.

```python
options = PrerecordedOptions(
    model="nova-2",
    smart_format=True,
)
response = deepgram.listen.prerecorded.v("1").transcribe_file(payload, options)
```

The transcript produced by this call is what Claude later uses to suggest interview questions.